**Briefing: Hebbia in the Claude marketplace**

Hebbia has a listing in the Claude marketplace on claude.com, at https://claude.com/marketplace/plugins/hebbia. Its tagline is "AI for financial rigor", and the page carries an "Add to Claude" link.

**What is offered.** The product described is the Hebbia MCP server, where MCP stands for Model Context Protocol. In the listing's words, it serves to "Bring Hebbia's institutional intelligence into Claude."

**What it is said to do.** The listing makes two claims about use. The first concerns judgment: users can draw on what their own firm knows in order to make better decisions on deals and investments. The second concerns execution: users can run financial workflows that begin with research and extend to building reports, slides and financial models. Both statements are the listing's own description of the server.

**What tools it includes.** The server provides six tools, which fall into three groups by name:

| Name pattern | Tools | Count |
|---|---|---|
| Begins with `list_` | `list_organizations`, `list_projects`, `list_sources` | 3 |
| Begins with `ask_` | `ask_project`, `ask_sources` | 2 |
| Single word | `ping` | 1 |

Projects and sources each appear in both a `list_` name and an `ask_` name, while organizations appear only in `list_organizations`. The spelling differs in one place: `list_projects` is plural and `ask_project` is singular, whereas `list_sources` and `ask_sources` are both plural.